# Onboarding note for a Java developer joining the ticket-triage service

Welcome. Our service classifies support tickets through the Claude API with the Java SDK, and it relies on prompt caching, the feature that reuses a prompt prefix marked with `cache_control`. These details tend to surprise newcomers.

**Field names differ in our language.** The raw API reports cache activity under `usage` as `cache_creation_input_tokens` (tokens written) and `cache_read_input_tokens` (tokens reused). Java spells them `cacheCreationInputTokens` and `cacheReadInputTokens`, and so does PHP. Colleagues on C# or Go see `CacheCreationInputTokens` and `CacheReadInputTokens`.

**A failed attempt to cache throws nothing.** When a prompt is shorter than the model's minimum, the request succeeds and is simply processed uncached, whether or not it is marked. Two zeros in those fields mean nothing was cached, and length is the likely reason.

**Our 900-token prompt behaves differently per model.**

- Claude Sonnet 5.6, Claude Sonnet 5.5 and Claude Haiku 5.5 need 512 tokens, so it caches.
- Claude Sonnet 5 and Claude Sonnet 4.6 need 1,024, so it falls 124 tokens short. Expanding it could lower total cost, because cache reads cost much less than uncached input and we reuse the prompt constantly.
- Claude Haiku 4.5 needs 4,096, far out of reach.

**Platforms mostly agree.** Every model's minimum is 512, 1,024, 2,048 or 4,096 tokens, and the number is the same wherever the model is available on the Claude API, Claude Platform on AWS, Claude Models on Google Cloud (Google managed) and Claude in Microsoft Foundry. Amazon Bedrock (`bedrock-mantle`) is operated by AWS. For its minimums, failure behavior and usage field names, use the Bedrock prompt caching documentation.